**Questions and answers on reading a Blast Radius report**

Blast Radius is a Claude Code mod that stops risky Bash calls and asks for Proceed or Cancel.

*Why did the report appear above the prompt instead of in a pane?*
A pane needs room, and Claude Code doesn't place one when the terminal is narrow. The mod looks at `isPlaced` and falls back to the `AbovePrompt` band, where it draws the same report.

*Which folder does the report describe?*
When the command line changes folder first, through `cd dir &&`, `pushd`/`popd` or `git -C dir`, measurement happens in that folder. For example, `git -C dir reset --hard` is measured in `dir`. Parentheses limit the effect: a `cd` inside `( ... )` does not carry past them, which matches the shell.

*What does it list for a hard reset?*
For `git reset --hard`, Blast Radius uses `git status --porcelain` to list files with uncommitted changes and adds the output of `git diff --shortstat`.

*Is that the same for `git checkout -- .` and `git restore .`?*
No. For those two commands the list is of files with unstaged changes.

*Why do some migrations show a list while others show a note?*
Four forms are recognized: `manage.py migrate`, `db:migrate`, `alembic upgrade` and `prisma migrate`. For these the mod gets the pending migrations from the tool's own status command. Any other `migrate` command produces only a note that the pending migrations for that tool can't be listed.